A team lead at a travel startup, Tomás, is asked by a colleague what exactly comes in the package before they install an evaluation add-on for Claude. He needs a short, accurate inventory.

The DeepEval plugin in the Claude marketplace includes three skills, named deepeval, deepeval-otel and deepeval-tracing. Each has its own job. The deepeval skill is the DeepEval evaluation workflow for AI agents and LLM applications. The deepeval-otel skill exports raw OpenTelemetry traces from an AI application to Confident AI's Observatory. The deepeval-tracing skill instruments an application with DeepEval's native tracing so that its behavior is visible in Confident AI.

Tomás can therefore tell his colleague that one of the three skills handles evaluation and the other two handle traces, one through OpenTelemetry and one through DeepEval's own tracing.